Before writing any automation, Yusuf, a solo developer running a translation service, wants a quick look from his terminal at the telemetry exports his organization has set up. His organization calls the Claude API at `api.anthropic.com`, and his key is in the `ANTHROPIC_API_KEY` environment variable.

A single curl command against List Telemetry Destinations, a beta organization endpoint, is enough:

```bash
curl https://api.anthropic.com/v1/organizations/telemetry_destinations \
    -H 'anthropic-version: 2026-10-21' \
    -H "Authorization: Bearer $ANTHROPIC_API_KEY"
```

The request is a `GET`, and the key travels as a bearer token in the `Authorization` header. With no query parameters, Yusuf receives the first page of up to 20 destinations, newest first. Claude Platform on AWS and Google Cloud (Anthropic managed) use different hosts and different authentication for the same listing.